One generic helper was supposed to process every listing in a logistics startup's Go admin tool. It compiled for models and message batches, but the developer got a type mismatch as soon as she passed it the listing of uploaded files.

The cause is that list methods in the Anthropic Go SDK (anthropic-sdk-go) use two different pagination types. `client.Messages.Batches.List` and `client.Models.List` return `*pagination.Page[...]`, while `client.Files.List` and `client.Skills.List` return `*pagination.PageCursor[...]`. A function whose parameter is declared as a `Page` pointer won't accept a `PageCursor` pointer, so she writes one helper for each type.

```go
models, err := client.Models.List(ctx, anthropic.ModelListParams{})
// *pagination.Page[anthropic.ModelInfo]

files, err := client.Files.List(ctx, anthropic.FileListParams{})
// *pagination.PageCursor[anthropic.FileMetadata]
```

Batches go with models, as `*pagination.Page[anthropic.MessageBatch]`, and skills go with files, as `*pagination.PageCursor[anthropic.Skill]`.